An offer letter under the hiring-screener skill, part of Anthropic's Small Business plugin, states the role, the start date, the pay, the classification and the reporting line. It also spells out any conditions attached to the offer. The skill's onboarding reference names three such conditions: a background check, license verification and a probation period.